Hamid manages HR for a chain of veterinary clinics in several states. He has drafted new wording for the attendance rules and worries that it may clash with other parts of the employee handbook, or with the add-on pages written for particular states.

The handbook-updates skill, part of the Employment Legal plugin in the Claude marketplace, addresses that worry. It diffs a proposed handbook change against the current version, meaning that it compares the two texts to show what differs. It then flags ripple effects and impacts on state supplements, the additions that apply where a state's law differs. The skill is used when a user says things like "update the handbook", "add this to the handbook" or "handbook change". Hamid can give Claude his draft, say "add this to the handbook", and read the flags before he adopts the new wording.